A brand guidelines Skill is the example Anthropic uses to illustrate Skills in its guide "Skills explained," dated March 5, 2026. A Skill is a folder of instructions, scripts and resources that Claude loads when relevant, and this one holds a company's color palette, typography rules and layout specifications. Anthropic says that when Claude creates presentations or documents, it applies these standards automatically, without the user needing to explain them each time.